# Design note: repository setup for an MCP SDK aiming at Tier 1

**Goal.** Arrange the repository so that evidence for Tier 1 (Fully Supported) of the Model Context Protocol (MCP) SDK tiers accumulates through normal work.

**Issue types.** Every issue gets exactly one type. We can do this with three labels:

| Label | Use when |
| - | - |
| `bug` | Something isn't working |
| `enhancement` | A new feature is requested |
| `question` | Further information is requested |

The alternative is GitHub's native issue types, which meet the requirement with no type labels at all.

**Why labeling discipline matters.** MCP SDK repositories must use the standard triage labels, and two tier metrics are derived from them. Triage response time spans issue creation to first label. Critical bug resolution time spans the `P0` label to the issue's close. The timing of labels and closes therefore determines our numbers.

**Conformance.** The measuring tool is the suite at github.com/modelcontextprotocol/conformance. Official SDKs run it against their default branch and publish the results, so our setup does the same.

**Published material.** Tier 1 calls for the following:

- A stable release with clear versioning. We follow idiomatic versioning patterns and document a policy for breaking changes.
- Comprehensive documentation in which all features have examples. Covering only core features would meet Tier 2, not Tier 1.
- A published policy for updating dependencies.
- A published roadmap. It has to list concrete steps and work items tracking the required specification components, which are the non-experimental features and optional capabilities.